Any fact in the body of an S&P Global earnings preview, numeric or not, leads by a click to its own Appendix row. A qualitative claim is linked through its key phrase:

```html
<a href="#ref-25" class="data-ref">management flagged tariff headwinds</a>
```

Reference numbers start at `ref-1` and rise sequentially, and a claim cited several times keeps the same ID each time. Only chart axis labels and tooltips may go without links. This is the hyperlinked claims rule of the earnings-preview-beta skill's report template in the anthropics/financial-services repository.